After overwriting the system prompt of a gardening-supply chatbot, a developer hopes to get the old wording back. The API can tell when a prompt differs from the previous one, so he assumes it keeps a copy.

It does not. For cache diagnostics, the Claude Messages API feature behind that comparison, Anthropic stores neither the raw text of prompts nor Claude's outputs. What it retains briefly is a fingerprint consisting only of cryptographic hashes and token-count estimates, so that the next request can be compared. The fingerprint is keyed by the response `id`, scoped to the organization and workspace, and used for no other purpose. It exists only for requests that include the `diagnostics` object and expires after a short period.

Passing that `id` as `previous_message_id` can return `system_changed`, showing that the system prompt differs. The earlier wording has to come from the developer's own records.